A shipyard's engineer is backfilling a risk column for every plugin version the company has ever stored. The oldest rows are either empty or look milder than similar recent ones.

Both patterns are expected from `reach` in the Plugins API (Claude Enterprise only), the value that summarizes how far a version reaches on members' machines and beyond. A version stored before components were recorded can have `reach: null`, which means unclassified and should not be filled in as `contained`. For rows that do have a value, the server normally worked it out when the version was stored, using the rules of that time, so an older value can understate the reach. To look at an old version directly, he can download its files:

```
GET /v1/organizations/plugins/{plugin_id}/versions/{version}/content
```